IT teams looking for a member's conversations, generated artifacts, delegation configurations, or workspace files from the now-closed Claude Science desktop app will find them on the member's computer, because the app stores member content locally. The content takes the form of a local database together with files, separated by organization. The place to look is the `orgs/<organization-id>/` subfolder of the app's data directory.